**Where's the completion date on a Claude Academy enrollment? I don't see it next to `created_at`.**

It isn't a top-level field. In results from the List Academy Enrollments endpoint (Claude Enterprise organizations only), the date lives inside the `status` object when the status type is `completed`. The field is `completed_at`, an RFC 3339 timestamp of when the member completed the course:

```json
{
  "status": {
    "type": "completed",
    "completed_at": "2026-12-08T18:04:10Z"
  }
}
```

`completed_at` is null when the date is not known. A null there doesn't mean the course is unfinished, so decide completion from `status.type` and use `completed_at` only for the date, allowing for its absence.